To assess an IP indemnity, a reviewer looks at its scope, cap and procedure, along with exclusions for user modifications, combinations and unauthorized use. For a warranty, the points are original work, authority to grant, and non-infringement of third-party rights. A license grant raises eight points: scope, exclusivity, territory, field of use, sublicensability, term, termination triggers, and the royalty or fee structure. These checklists are the ones Claude applies under `ip-clause-review`, a skill that Anthropic includes in the `ip-legal` plugin of claude-for-legal.